The invoice-chase skill in Anthropic's Small Business plugin tells Claude to pull from every connected accounts-receivable source first and deduplicate afterwards. Its reason is that one invoice can appear in both the owner's ledger and a payment processor. Duplicates are matched on three things together: customer, amount and date. Where a match is found, the skill prefers the ledger's version, since that is what the owner's books say.